A community chat bot hosts trivia nights, and Claude loads long rounds of questions through a tool. The bot leaves the loop to the SDK. When a round arrives as broken JSON, the whole session crashes, and the author looks for a way to tell Claude what went wrong.

The bot uses the Claude tool runner (beta) with `eager_input_streaming` on. In both the Python and TypeScript runners, the error for tool JSON that cannot be parsed surfaces from the runner's iteration, so the loop itself is wrapped:

```python
try:
    for item in start_runner():   # the bot's own setup
        handle(item)
except ValueError:
    retry_request()               # capped
```

An error `tool_result` is not possible here. The SDK raised before the block completed, so no `tool_use_id` exists to answer, and the recovery is to re-issue the request. The handler catches only the parse error, lets typed API errors through, and caps retries.